The plant profile at `profile_path`, and any rate at `rates_path`, are read only after two earlier actions: running the setup finder and carrying out its `setup_page_first` step. The finder command is shown here, and it must be launched from the task's own folder rather than after a `cd` into the plugin.

```
python3 -I <this skill's folder>/../../shared/scripts/plant_setup.py find
```

This is the first thing the trade-study-report skill in the Claude for Manufacturing plugin tells Claude to do.